**In Claude Managed Agents, I want to try a different model and system prompt for one run. Do I have to edit the agent or create a copy of it?**

Neither is needed. You can override the agent's configuration at the moment you create the session. In the session creation request, pass `agent` with this type:

```
type: "agent_with_overrides"
```

Five things can be replaced this way: the model, the system prompt, the tools, the MCP servers, and the skills. The replacement applies to that one session only. The agent's own saved configuration stays as it was, which suits a one-off experiment like yours. Per-session overrides have been available since June 30, 2026.